A public library's renewal assistant, written in Python on `claude-sonnet-5-5`, sometimes types a book title before the search field has focus. The developer reused a helper that sends all of a turn's tool calls to a thread pool at once.

The browser use tool (`browser_toolset_20260801`) on the Claude API calls a turn with several member `tool_use` blocks a batch action. Members are the toolset's individual tools. A typical batch carries these names and inputs:

```text
left_click  {"target": {"type": "ref", "ref": "ref_3"}}
type        {"text": "install"}
key         {"text": "Enter"}
```

The response shape is the same as parallel tool use, which is why the helper accepted it. The execution rule differs: the application's executor, the code that drives the browser, must run the blocks one after another in the order they appear, never concurrently. Later calls usually depend on earlier ones, so a plain loop over `response.content` replaces the thread pool.